# Troubleshooting: a Claude Design Admin can't manage a design system in Artifacts

**Symptom.** On a Claude Enterprise plan, a member's custom role has Claude Design Admin set to "Can manage," yet the member can't share a design system created in Artifacts with the whole organization, make it the default, or delete a colleague's shared one.

**Cause.** The Claude Design Admin permission works only in the standalone Claude Design app at claude.ai/design. There it can reserve three actions: publishing a design system across the organization, setting the organization default, and permanently deleting a design system. It grants nothing over design systems created in Artifacts.

**Fix.** Hand the task to an organization Owner or Primary Owner. In Artifacts, only they can share a design system with everyone, set or remove the default, or delete someone else's design system that is shared with everyone. If the design system belongs to another person, its creator must first invite the Owner in the Share dialog at the highest access level. Sharing with everyone must happen before the design system can become the default.

**Related symptoms**

- *A member can't create a design system in Artifacts at all.* On Enterprise plans, custom roles control creation. Open the role's Capabilities tab and check whether Design systems, under Artifacts, is on. A user with access can create a design system, share it with specific people, and delete their own.
- *A member sees a note telling them to contact their administrator in standalone Claude Design.* They tried to publish, set the default, or delete without the Claude Design Admin permission. They can still create, edit, and use any published design system.